Anyone who learns a Telegram bot's username can DM it, since such bots are publicly addressable. When the bot forwards messages to a Claude Code session, that openness is a problem: without a gate, a stranger's text would land directly in the assistant session. To decide who gets through, the Telegram plugin for Claude Code (in the anthropics/claude-plugins-official repository) applies an access model to inbound messages.